Editors at a publishing house will search and update manuscripts from Claude Enterprise through an MCP tunnel. The developer preparing the connector wants them to get read and write permission and to remain connected afterwards.

Both goals belong in **Requested scopes**, a field of the **Tunnel OAuth configuration** (the connector setting that holds the OAuth values for a tunneled MCP server). It lists the scopes that Claude asks for at sign-in, with spaces between them:

```text
openid docs:read docs:write offline_access
```

The last entry is what keeps members connected. He checks the authorization server's metadata, and if `offline_access` appears there, he adds it to the list. This check has to happen before an Owner adds the connector, because the values are fixed from then on, and a correction means removing the connector and adding it again.